**I want a clean test of whether an instruction carries over between Claude chats. Do I have to switch memory off completely?**

No. Claude lets you turn memory off for a single chat only. Start a new chat and, if memory is on, turn it off for that chat before you send your first message. The Help Center explains how. You should see an empty chat with none of your earlier messages in it. Then ask the same question you asked before and compare the answers. An instruction typed only in another chat, such as answering in tables, likely won't be followed, while one saved as a standing instruction in Settings should be.